`linkedin-lead-gen-forms`, a skill in the Claude marketplace plugin LinkedIn Ads Skills by PaidSync.ai, reviews and builds LinkedIn Lead Gen Forms. Its listing says the aim is "lead quality, not just volume". The skill compares cost per lead against cost per qualified lead from the CRM, and it also looks at form opens and completion rate, along with fields and custom questions.